**Q: Quality scores are covered in our eval of a Claude-powered research agent. Is a grade per case all that people record? It feels like I'm throwing away information from each run.**

You are. The eval runner, meaning the script that sends each input through your app, can also log side-channel metrics: measurements taken on every case in addition to output quality. The menu is:

- output length, in words or tokens
- tool-call count
- whether the model refused
- whether the response hit `max_tokens`
- format adherence, when the output is structured
- cost
- latency

For your research agent, tool-call count shows how many calls each case took, and the `max_tokens` flag marks the answers that ran into the token limit. Format adherence applies only if the agent returns structured output.